**Before I write a `subject_prefix` for my Anthropic rule, how do I predict the subject string GitHub will send for a given run?**

Work it out from the repository and the trigger. The `sub` claim of a GitHub Actions identity token begins with `repo:<owner>/<repo>:`, and its ending depends on the kind of run. Branch pushes end in `ref:refs/heads/<branch>`, pull-request runs end in `pull_request`, and environment-gated deployments end in `environment:<name>`.

Take the repository `your-org/your-repo`. A push to main produces `repo:your-org/your-repo:ref:refs/heads/main`, while a pull-request run produces `repo:your-org/your-repo:pull_request`.

In Workload Identity Federation, the federation rule matches this claim to decide which runs can get a Claude API access token. A `subject_prefix` written for pushes to main therefore doesn't describe pull-request or environment runs.